**The ramp limit is separate for Claude Sonnet 5.6**

Claude Sonnet 5.6's ramp limit is its own and isn't shared with Claude Sonnet 5.5. Rate limits work differently: on the Claude API the two models share them, and that includes any custom limits. Because of the separate ramp limit, heavy traffic should go from Claude Sonnet 5.5 to Claude Sonnet 5.6 gradually, even when the shared rate limits already cover the total volume.